**If I tell Claude "change strategy to LIFO" with the TRES Finance plugin, will it just switch it and rerun the numbers for me?**

Not without asking you. The tres-cost-basis skill in the TRES Finance plugin for Claude Code instructs Claude to always confirm with the user before updating the cost basis strategy. The skill's reason is that the change affects all future cost basis calculations and requires a recalculation. The rerun is a separate decision too: after the strategy has been changed successfully, the skill has Claude ask whether you want to trigger a cost basis recalculation. The instructions therefore call for two questions, one before the update and one after it.